Anthropic's Enterprise AI Transformation Guide for Life Sciences shares examples from four named organizations: Bluenote, Biomni, FutureHouse, and Novo Nordisk. The guide presents how teams at each put AI to work to drive better scientific and regulatory outcomes, alongside its coverage of use cases and business cases.